Parameter types in the Anthropic Go SDK, recognizable by `Param` in names like `MessageNewParams` and `ToolUnionParam`, exist for outgoing requests only. Marshaling them works correctly, so `json.Marshal` is fine for storing or forwarding a request. The reverse trip is incomplete. Unmarshal JSON into one and marshal it again, and three things can disappear with no error: keys the struct doesn't define, unknown variants of most unions, and explicit nulls on fields whose type isn't `param.Opt[T]`.

```go
b, err := json.Marshal(original) // correct JSON for storage or forwarding
```